Claude Sonnet 5.6 is a model that always thinks, which means that its reasoning before an answer can't be turned off on the Messages API. Code that turns off thinking fails on a model that always thinks. When an application that ran with thinking off moves to Claude Sonnet 5.6, the recommended starting point is `low` effort.